**Status line program output**

The status line in Claude Desktop on third-party (3P) displays the first non-empty line that the installed status line program writes to standard output. Claude Desktop reads it as UTF-8 and shows up to 200 characters above the message box. Markup and links appear as plain text. If the line is wider than the message box, it ends in "…", and hovering over it shows the line in full.